**Three rules for the request after `pause_turn`**

`pause_turn` means that a server-tool loop in the Claude Messages API reached its iteration limit. For a request without Resumable Messages (beta), the continuation follows three rules. First, the earlier messages stay, and the paused response's `content` is appended unchanged as an `assistant` message, along with any `server_tool_use` block that has no result block. Second, no user message follows that `assistant` message. Third, the `tools` are the same as before.